**What happened to the "default" permission mode label**

Users who look for the "default" permission mode in Claude Code 2.1.200 will see a different label in the CLI, in `--help`, in VS Code and in JetBrains. The value `default` was not dropped, so a flag or setting that contains it is still accepted. Next to it, `--permission-mode manual` and `"defaultMode": "manual"` now work too, because that release renamed the mode to "Manual".